**Verifying that Claude follows your Slack policy**

Confirming that Claude's Slack setup matches company policy takes three pieces of information. You need to know what applies in every channel, where each of those values was set, and which channels and workspaces hold a given set of access, such as a group of connectors or repositories (a Claude Tag Bundle). Gathering them is the audit workflow of the Claude Tag API, a beta feature restricted to Claude Enterprise organizations, which combines the setting levels and names the origin of each value.